**Q: Where does stage 1 of Claude Security's attack-surface-analysis get the code it examines? Does it download anything?**

It downloads nothing. Default Attack Surface Reduction, stage 1 of the attack-surface-analysis skill in Anthropic's Claude Security plugin for Claude Code, receives no handoff. Its first step is to establish the baseline. For that step, the target's code is the local checkout named in Claude's starting instructions, and Claude is told to fetch no code. Claude also records the pin that the starting instructions give. Every reachability claim the stage makes, such as a statement that some code can be reached in the default configuration, is relative to that pin.